# Design note: a Claude Desktop bootstrap endpoint without `bootstrapOidc`

**Context.** Our bootstrap server is the HTTPS endpoint from which Claude Desktop fetches its configuration, including inference credentials. We do not plan to configure a separate identity provider through `bootstrapOidc`, which leaves two authentication modes. Claude Desktop identifies itself either with the signed-in user's bearer token or with request headers we configure, and each mode corresponds to one of these.

**Option A: request headers.** The endpoint would authenticate the device or a service account. We would deploy `bootstrapUrl` together with `bootstrapHeaders` and/or `bootstrapHeadersHelper`. Possible credentials are a static `Authorization: Basic …` header, an API-key header, or a short-lived token fetched from our secrets manager by a script on the device. Users see no browser step and never sign in individually. The limitation is that we can't tailor the response to the signed-in user unless the headers themselves identify that user.

**Option B: device code.** Our bootstrap server, or the gateway behind it, would act as the authorization server. We would need to implement RFC 8414 discovery and the RFC 8628 device-code grant. MDM carries `bootstrapUrl` and nothing else. If the configuration fetch and inference share an origin, the user signs in once for both.

**Decision.** We want per-team model lists and we serve configuration and inference from the same origin, so we take option B.

**Consequences for the handler.**

- With no headers configured, a user who needs to sign in causes Claude Desktop to send an initial request that has no bearer token. The handler answers it with `401`.
- Every response sets `Cache-Control: no-store`. A reverse proxy or CDN between the app and the endpoint could otherwise cache the credentials issued to one user and serve them to whoever asks next.